A morning briefing fires at 7:30am and gathers the calendar, the pipeline and overnight Slack onto a single page. Anthropic's guide "Deploying Claude across your organization" offers this as an illustration of Claude Cowork skills (markdown files that repeat a task consistently) that users have bundled, built themselves and scheduled to run on their own, returning analysis or carrying out a daily workflow. On the guide's five-level adoption ladder, that stage is Level 3.